Scheduled tasks let a user ask Claude to run a piece of work on a recurring schedule, such as a summary of their inbox every Monday morning. They can run in the cloud, so they keep going when the computer is off. Tasks that use files or apps on the user's computer still need Claude Desktop open. In the new Claude experience, which merges Claude Cowork and chat, the user requests the schedule in a conversation with no mode to pick.